Thirty days of data retention is required for certain Claude models, so the choice of model matters even to an organization that already has a legacy zero data retention (Legacy ZDR) arrangement. The requirement is lifted only where the organization qualifies to use those models with zero data retention. Since the Legacy ZDR rule is set per model, it has to be looked up for the specific model in use. Anthropic calls the models subject to this requirement Covered Models.